Validating a problem hypothesis, mapping the competitive landscape, and running customer discovery are all jobs that a founder can approach with AI. Guidance on how to do each of them appears in a practical guide from Anthropic that offers exercises, frameworks, and prompts for Claude. That guide is "The founder's playbook: Building an AI-native startup," published in May 2026.